Prompting for tool use on Claude Opus 4.8 means telling the model explicitly when its tools should be used and how to use them properly. This helps in scenarios that need more tool calls, since the model tends to favor reasoning over tools. Web search is one example: if the model is not using the web search tools provided, the prompt should describe clearly why and how it should.